**Export formats for Claude artifacts?**

Claude artifacts, the decks, documents, designs, dashboards, and animations that Claude makes for you, can be downloaded into common file types. Anthropic names PowerPoint, Google Slides, PDF, MP4, and HTML, and says there are more. Downloading a file isn't the only way to move your work out of Claude. You can also send visuals, slides, dashboards, and animations to the tools you already use and keep working on them there. Anthropic's Artifacts page lists these as two separate options, labeled "Export it" and "Pass it on."